Each entry in `egress.allowed_hostnames` is an exact public hostname that sandboxes can reach through the egress gateway of self-hosted Claude Managed Agents. The setting has no default. The form of an entry decides which ports it opens. A bare `api.example.com` allows port 443 for `https` URLs and port 80 for `http` URLs. Adding a port, as in `api.example.com:8443`, restricts the entry to that port. Use the setting only with `egress.gateway_enabled: true`, since the server doesn't start otherwise.